**List Review Cases URL on Google Cloud (Anthropic managed)**

List Review Cases, the beta endpoint that returns Anthropic's compliance review cases about flagged messages, is served from `claude.googleapis.com` on Google Cloud (Anthropic managed). The URL contains the Google Cloud project, the location `global`, and the segment `claudeOrganization/invoke`. After that prefix comes the same path as on the direct Claude API, `/v1/compliance/review/cases`.

```
https://claude.googleapis.com/v1/projects/$ANTHROPIC_GOOGLE_CLOUD_PROJECT/locations/global/claudeOrganization/invoke/v1/compliance/review/cases
```